**Q: Experienced with the Messages API, first time batching. I figured each item in a Claude batch either passes or fails. Are two branches enough?**

Plan for four. In the Message Batches API, a result's `result.result.type` is `"succeeded"`, `"errored"`, `"canceled"` or `"expired"`, so a pass/fail split would lump three different outcomes together.

With the Anthropic Python SDK, you read the results by iterating over `client.messages.batches.results`:

```python
for result in client.messages.batches.results(message_batch.id):
    print(result.custom_id, result.result.type)
```

In that loop, `client` is an `anthropic.Anthropic()` instance and `message_batch` is your batch. Each result also has `result.custom_id`, the identifier you assigned when creating the batch, which tells you which original request the outcome belongs to.